**`ZoomMtg.BreakoutRoom.getUserStatus`**

`getUserStatus` is a Zoom Web SDK method that takes a `userId` and returns an `attendeeStatus` value in `response.result`. The Zoom plugin's breakout-rooms reference (anthropics/knowledge-work-plugins) recommends calling it before assigning a user to a breakout room. When `attendeeStatus` equals 3, labelled IN_BO, the user is already in a breakout room and should be moved instead of assigned.

```javascript
// Check before assigning
ZoomMtg.BreakoutRoom.getUserStatus({
  userId: userId,
  success: (response) => {
    const { attendeeStatus } = response.result;
    if (attendeeStatus === 3) {  // IN_BO
      // User already in a room - move instead of assign
    }
  }
});
```